**What is "Mastodon Posts Skills - Automations.app", and who makes it?**

Mastodon Posts Skills - Automations.app is a plugin listed in the Claude marketplace. Its developer is Automations.app. The plugin bundles 12 Agent Skills, which its listing describes as "practical Mastodon Agent Skills" for organic posting on the fediverse, the federated network that Mastodon servers belong to. The skills carry names that start with `mastodon-`, such as `mastodon-community-feedback-poll`, `mastodon-media-alt-text` and `mastodon-instance-norms-review`. Each one handles a separate part of the work, for example drafting a poll, writing image descriptions or checking a brand post against a server's local rules. The marketplace page has an "Add to Claude" link for adding the plugin.